A release engineer, Tomasz, notices an odd split. When colleagues tag @claude in comments, everything runs. His unattended automation job fails with "403 Resource not accessible by integration".

Both use the Claude Code GitHub Action (anthropics/claude-code-action). The error occurs when the action tries to fetch the authenticated user's information with a GitHub App installation token. Such tokens have limited access and cannot reach the `/user` endpoint, so the request returns a 403.

That explains the split. The problem typically affects only agent/automation mode workflows like his. Interactive workflows, started by @claude mentions, don't encounter it because they use the comment author's information.

The action now has `bot_id` and `bot_name` inputs, which default to Claude's bot credentials and avoid the need to fetch user information from the API. If Tomasz runs a custom bot, he specifies both.